Zoom Meeting SDK listener interfaces have many pure virtual methods, and the Zoom plugin's Linux reference says to implement all of them, even with empty bodies, to avoid "invalid new-expression of abstract class type" errors. For `IMeetingServiceEvent`, its example stubs out `onMeetingStatisticsWarningNotification`, `onMeetingParameterNotification`, `onSuspendParticipantsActivities` and this one:

```cpp
void onAICompanionActiveChangeNotice(bool isActive) override {}
```

Methods may vary by SDK version, so the SDK headers should be checked. These four stubs sit in `MeetingServiceEventListener`, part of the partner-built plugin in anthropics/knowledge-work-plugins.